To give a model a specific label in the Claude Office add-in's picker, such as "Opus 4.8" for `claude-opus-4-8`, an admin writes the model list as a JSON array in which `{id, label}` objects and plain ids may sit side by side. That array becomes the value of `available_models`:

```bash
available_models='[{"id":"claude-opus-4-8","label":"Opus 4.8"},"claude-sonnet-5"]'
```

If labels are not a concern, the same key takes ids separated by commas:

```bash
available_models='claude-opus-4-8,claude-sonnet-5'
```